When neither the default OkHttp-based client nor a customized copy of it suits a project, the Anthropic Java SDK can send Claude API requests through a client class that the developer writes. That class is used to construct `AnthropicClientImpl` or `AnthropicClientAsyncImpl`, and the project depends on `anthropic-java-core` where it would normally list `anthropic-java`. The interface that the new class has to implement is named `HttpClient`.

```xml
<dependency>
    <groupId>com.anthropic</groupId>
    <artifactId>anthropic-java-core</artifactId>
    <version>3.27.0</version>
</dependency>
```